**Upgrade guide: output behavior that depends on the `ant` version**

Two versions of the Anthropic CLI (`ant`), the shell client for the Claude API, matter for anyone who parses or watches its output.

**`ant` 2.17.0: YAML for lists and streams.** In this version the `yaml` form of lists and streams changes to one YAML list. Search scripts for `--format yaml` on such commands and switch them to `jsonl`:

```sh
# affected by the change
ant beta:sessions:events list --session-id session_01... --format yaml

# recommended for scripts
ant beta:sessions:events list --session-id session_01... --format jsonl
```

A person watching a live `stream` command has a different need. To have events appear as they arrive, pass `--format yaml` and do not add `-r` (`--raw-output`, the flag that prints strings unquoted).

**`ant` 2.17.0: which commands open `explore`.** `explore` is the CLI's interactive TUI. When a command runs at a terminal without `--format`, it opens as follows:

| Command | Before 2.17.0 | 2.17.0 and later |
|---|---|---|
| list | opens `explore` | opens `explore` |
| retrieve | opens `explore` | opens `explore` |
| `stream` | opens `explore` | does not |

On lists and streams, `explore` pays no attention to `--transform`, `-r` or `--max-items`. For a list, `--format json` avoids the TUI and lets those flags work.

**`ant` 2.7.0: unquoted error strings.** Error responses have their own output flags, `--format-error` and `--transform-error`, which mirror `--format` and `--transform` (the GJSON path flag). A script that relies on `-r` to unquote a string picked by `--transform-error` needs 2.7.0 or later.